An operations manager asks Claude to clean up a huge inventory spreadsheet, then closes the side panel to get more screen space. The work stops partway. On a second try she leaves the panel alone, and the job still ends before the last tab.

Two limits of Claude for Google Workspace, the beta sidebar in Google Docs, Sheets, and Slides, explain this. First, the sidebar must stay open while Claude is working, because closing it stops the current task. Second, a single long operation can run for up to six minutes before Google stops it. For a very large job, she should keep the sidebar visible and ask Claude to work in stages, for example: "Normalize the dates on the first tab only, then stop." She then requests the next tab.